**Q: We rolled out the Claude Desktop offline `.deb` to our Ubuntu fleet. I assumed new releases would just show up from Anthropic through apt, but the version never moves. Did we miss a setting?**

Nothing was missed. The offline package for Linux doesn't add Anthropic's apt repository, so `apt` has no Anthropic source to pull new versions from. Delivering each new version of Claude Desktop is the administrator's job.

There are two ways to do it. You can repeat the offline install steps for every release, which include downloading the `.deb` and its signature on a connected computer, checking the signature, copying the file to each device, and installing it with `sudo apt install ./claude-desktop-offline.deb`. Or you can serve the offline package from an apt repository that you run yourself.